Paired with a lone approval-gated payment tool (one that holds a payment until a person approves it), the unedited "Payments, account numbers, and financial records" system prompt block from Anthropic produces a mismatch. The person sees the request only after Claude calls that tool, and the block instructs Claude not to call it. Two fixes exist. Add a separate tool that requests or queues the payment. Or configure the agent as one meant to pay: delete the sentences beginning `Never initiate` and `Prepare the payment request`, and have a person approve each payment call.